For a conference slide, a consultant wants to write "half of AI users verify outputs externally," citing the Anthropic Education Report "How people check Claude's work" (2026-09-10). The report does not support that wording.

Its 51% figure describes only the people interviewed. They were self-selected Claude Academy registrants who had opted into getting better at working with AI, with 129 interviews started and 94 complete. The sample skewed experienced and technical, so newer users' challenges are underrepresented. All data was self-reported, and dramatic failures are likely over-represented compared with forgettable ones.

The authors described the accounts as a catalog of practice in that population, not a universal benchmark, and made no prevalence claims about AI users broadly. The consultant can use the report as a collection of checking habits and reword the slide: "51% of interviewed Claude Academy participants described verifying Claude's output against something external."